**Judging by the name, `mongodb-connection` is the skill that logs Claude into my Atlas cluster, right?**

No, its job is different. In the MongoDB Atlas (Managed MCP) plugin, the `mongodb-connection` skill optimizes MongoDB client connection configuration: pools, timeouts, and patterns. It does so for any supported driver language, so it isn't tied to a single one. If you want the pool or timeout settings of a MongoDB client tuned, this is the relevant skill. Access to your cluster is handled at the plugin level: you sign in with your Atlas account, and the plugin connects to MongoDB Atlas clusters through the Atlas Managed MCP Server.